The find-gadgets skill is one of four skills in the Gadget Flow plugin for Claude. It finds gadgets, products or gift ideas on Gadget Flow, and it can also read a Gadget Flow product page, review or blog guide. According to the plugin's listing, the skill is for cases where someone asks to find a gadget or gift, or asks what Gadget Flow has.